**How many failed revisions before giving up**

Five revise cycles may fail back to back on Opus before the solver abstains, compared with three on Haiku and three on Sonnet. Opus receives the extra attempts because it is trusted to fix the proof eventually. The failures must be consecutive to count toward the limit. These values are the per-tier abstain thresholds of math-olympiad, Anthropic's Claude Code plugin for competition math with adversarial verification, which would rather report no confident solution than bluff.